Zoom CoBrowse SDK quickstarts assume Vite or another modern build pipeline, so an adaptation to plain HTML or Express can break. The Zoom plugin's cobrowse-sdk troubleshooting guide gives two fixes. Load the SDK exactly as the official snippet expects, because script order matters. Avoid bundler-only patterns in plain HTML, such as ESM (ECMAScript module) imports and `import.meta`, unless you add a bundler.